**Q: If I mistype a setting name in a Claude apps gateway policy, will it be caught or silently passed to developers?**

It depends on where the typo is. At boot, the Claude apps gateway validates every `code` or `cli` block (the policy's Claude Code settings) against the CLI's settings schema. An unrecognized top-level key fails the boot, and the error names every offending key, so you can fix them together.

Some parts of the schema are deliberately open and accept arbitrary values, because newer clients may recognize entries that the gateway's schema doesn't. These include `env`, `pluginConfigs`, and keys nested under `permissions`. A misspelled variable name under `env` therefore passes validation. Smoke-test a new policy on one client before rolling it out.